`host-ask-unmute-audio` is an audio event in the Zoom Video SDK for Web. It fires when the host asks the local user to unmute. The payload has one field, `reason`, which takes one of three string values: `'Unmute'`, `'Spotlight'` or `'Allow to talk'`. A handler is registered with `client.on` as shown here.

```typescript
client.on('host-ask-unmute-audio', (payload: {
  reason: 'Unmute' | 'Spotlight' | 'Allow to talk';
}) => {});
```